An animation studio gives each artist a network-mounted home directory with a storage limit. Tomasz, a pipeline developer there, has filled his with render caches, and Claude Code now answers with `API Error: 401`.

Claude Code can't save a new or renewed login to its `.credentials.json` file when the filesystem has no room, so the repair has two steps, in order. Tomasz first deletes files he no longer needs from the filesystem that holds `~/.claude`. If he had pointed `CLAUDE_CONFIG_DIR` at another directory, he would clear space on the filesystem holding that directory instead. Then he signs in again, either by typing `/login` at the Claude Code prompt or by running this in his shell:

```bash
claude auth login
```